Claude Fable 5 is the example Anthropic gives of a Covered Model in its announcement of HIPAA coverage for local Claude Code and Claude Cowork. On HIPAA-ready Claude Enterprise plans that have this coverage, members can use Covered Models under Anthropic's business associate agreement (BAA). The coverage concerns Claude Code and Cowork running on a member's own computer, and it is available on request.